Cyber Verification Program use is possible alongside Enterprise Frontier Safeguards (EFS), Anthropic's beta Zero Data Retention (ZDR) offering for eligible organizations using Claude's most capable models. The pairing is available on some platforms only. With Legacy ZDR the condition is a different one: the organization needs a data retention exemption, and that exemption has to cover the program.